`@anthropic-ai/sdk` 0.121.0 is the version from which the TypeScript beta tool runner, `client.beta.messages.toolRunner`, resumes a paused turn without help. When a Claude turn ends with the `stop_reason` value `pause_turn`, the runner continues it. Automatic resumption applies to 0.121.0 and later only, so confirm the installed version before relying on it. Stop-reason checks in a streaming loop should let the value pass, as this condition on a turn's final `message` does:

```typescript
const mayContinue =
  message.stop_reason === "tool_use" || message.stop_reason === "pause_turn";
```